**Q: If I give Claude Code a backup model, will it kick in when I hit rate limits?**

No, rate-limit errors keep you on the current model. So do transport errors, authentication and request-size errors from the Anthropic API, and a denial by your organization's policy check.

Claude Code can move a request to a fallback model rather than failing it in these situations:

- The primary model is overloaded or unavailable, or it returns some other non-retryable server error.
- The model isn't available to your account.
- A safety classifier flags the request.
- An LLM gateway rejects the request with its own 400, 401, 402, or 403 error.